**Rewriting conditions in the launch-review tracker comment**

The launch-review skill in Anthropic's product-legal plugin (claude-for-legal GitHub repository) has a rule for wording conditions in its redacted tracker comment, the non-privileged block posted to a launch ticket. If a condition's phrasing would leak the underlying legal theory, Claude is told to rewrite it as the action. In the skill's example, "retaliation risk" becomes "route to GC before term date".